**`--labels` at key creation for Claude CMEK**

`--labels=anthropic-org-<ORGANIZATION_UUID>=true` attaches the organization label while `gcloud kms keys create` makes a new Google Cloud KMS key for Claude's customer-managed encryption keys (CMEK). The Google Cloud console equivalent is **Additional settings**, then **Add label**. A key made earlier is also usable, once the label has been added to it.

```bash
gcloud kms keys create <your-key-name> \
  --project=<your-project-id> \
  --location=<region> \
  --keyring=<your-keyring-name> \
  --purpose=encryption \
  --protection-level=hsm \
  --labels=anthropic-org-<ORGANIZATION_UUID>=true
```